**Plugin options (`manifest.userConfig`) in Claude Code**

`manifest.userConfig` defines plugin options for Claude Code plugins, and version 2.1.83 (March 25, 2026) made it available externally. With it, a plugin could prompt for configuration at the moment it was enabled. Values marked `sensitive: true` got their own storage: the keychain on macOS, and a protected credentials file on other platforms.